**Why Claude's morning post arrived an hour off**

If a summary Claude normally posts in Slack at 9am Pacific shows up at 10am, the clocks have probably just gone forward; if it shows up at 8am, they have probably gone back. The job's UTC time stayed where it was while local time moved around it, and this one-hour shift recurs at every daylight saving change. The fix is to tell Claude the local time you want and have it reschedule the job. The cause is the fixed UTC scheduling of Claude Tag routines, Claude's standing jobs.